**We're just starting out with Claude on Google Cloud, the Anthropic-managed version. Can our agents remember things between sessions there, and is anything excluded?**

They can, through memory stores, which are part of Managed Agents and let an agent keep information after a session ends. Claude Models on Google Cloud (Anthropic managed) has them in beta, and the coverage extends to all models.

The exclusion concerns where the session runs: memory stores aren't supported for sessions on self-hosted environments on this platform. Picking a different model won't lift that limit, because it is tied to the environment.

When you call memory store endpoints there, the required beta header is `agent-memory-2026-07-22`. Don't send `managed-agents-2026-04-01` alongside it on those calls, as the combination is rejected with a 400 error.